**New to this. How does Claude Code know that the text my MCP resource returns is Markdown?**

You tell it with a MIME type, which is a standard label for a data format. In the MCP Python SDK, the `@mcp.resource()` decorator turns a function into a resource (data people can attach to a message), and its `mime_type` argument sets that label. With version 2 of the SDK:

```python
@mcp.resource("agenda://spring-workshop", mime_type="text/markdown")
```

The value `text/markdown` tells Claude Code that this agenda is written in Markdown. When someone attaches the resource, the MCP server sends the label back in a `mimeType` field, together with the resource's address and its text.